A recruiter's assistant asks her whether to move a candidate's interview, and she answers two hours later. Meanwhile an unrelated job application arrives. The developer behind the tool must decide how each one reaches the assistant and whether they belong to the same conversation.

Anthropic's guide "Building always-on agents" (November 13, 2026) lays out the flow through an event inbox, a durable list of events. When an event comes in, the handler writes it to the inbox and wakes the worker. The worker reads whatever is pending, passes the events to the agent loop, waits for the run to finish, and marks the corresponding events as done. Events that continue earlier work, such as a user's reply, resume an existing session (the transcript of messages and tool calls), while everything else starts a new one. The recruiter's answer resumes a session, and the application starts another.